# Design note: who writes state and who draws it in the email agent demo

The UI State and Components Specification for the email agent in anthropics/claude-agent-sdk-demos (TypeScript, Claude Agent SDK) keeps data handling apart from presentation. UI state is persistent structured data, actions change it, and React components show it in chat. The interfaces reflect that split.

On the writing side, an action file such as `agent/custom_scripts/actions/add-expense.ts` describes itself through `config: ActionTemplate`: an `id`, `name`, `description`, `icon`, and a `parameterSchema` that lists `properties` and marks which are `required`. Its logic sits in an async `handler(params, context: ActionContext): Promise<ActionResult>`.

On the drawing side, a component gets just two props. `state` contains the full UI state, and `onAction` lets it request an action. The generic parameter ties the view to its data type:

```typescript
import { FinancialDashboardState } from '../ui-states/financial-dashboard';

export const Component: React.FC<ComponentProps<FinancialDashboardState>> = ({
  state,
  onAction
}) => {
  const { expenses } = state;
  return <div>{expenses.length} expenses</div>;
};
```

The separation leaves room for exceptions. When a component does need the backend, lifecycle hooks expose a `ComponentContext`. Through it the component can read and write with `uiState.get<T>(stateId)` and `uiState.set<T>(stateId, data)`, run an action with `triggerAction(templateId, params)` and await the `ActionResult`, and report through `notify(message, type?)` or `log(message, data?)`.

Bookkeeping for rendered components belongs to `ComponentManager`. It puts an instance into chat with `registerInstance(instance)`, supplies state plus config for a given ID through `getComponentData(instanceId)`, deals with lifecycle events in `handleLifecycleEvent(event)`, and prunes old instances with `pruneOldInstances()`.